A ticketing manager at a regional theater wants to drop the standard price of balcony seats for good, by more than the venue's rules allow. She asks what stops the change and whether another route exists.

In Anthropic's anthropics/commerce-agents repository, the merchant agent's pricing-promotions skill names the guardrails on staging: the per-change item cap, the movement caps, and protected fields such as a regulated fee. Her request runs into a movement cap, `max_price_delta_pct`, which bounds a permanent move. The skill says that because promotions end, the alternative to a permanent move over that cap is a date-bound promotion, one limited to particular dates. Claude is told to offer it for the operator to choose rather than stage it unasked in the move's place. The manager hears the option, and it is staged only after she chooses it.